`claude_desktop_config.json` defines MCP servers that you can use in a Claude Desktop SSH session, where Claude Code runs on a remote machine. Most of these servers start on the remote machine, so install the commands they run there. Desktop sends each server's arguments and its `MCP_` environment variables to that machine. Unless you trust the machine with your secrets, keep them out of those arguments and variables.